# `fold`, `as-tool` and `keep` Compared

The audit step of Anthropic's single-agent-loop-kit skill assigns each agent in a multi-agent system one of five verdicts: `main`, `fold`, `merge:<other>`, `as-tool` or `keep`. Three of them describe the fate of an individual subagent.

| | `fold` | `as-tool` | `keep` |
| --- | --- | --- | --- |
| Condition | A prompt (procedure, domain knowledge) plus some API calls; the work needs no separate context | Should keep its own context, and can do the job from one brief in one bounded call | Must exchange several messages with the user itself, or an outside party controls it |
| Outcome | Becomes a skill, tools, or both in the main agent | Called like any other tool; returns a structured result | The full handoff stays |
| Standing in the kit | The default | Not stated as default or rare | Rare |

With `as-tool`, the main agent keeps the conversation and the subagent has no voice of its own. The outside parties that justify `keep` are another company, a contract or a regulator.

The audit's inventory records how each agent works today, separately from its verdict. The `invoked_by` column holds `handoff` when the agent takes over the conversation, `tool_call` when it returns to its caller, `pipeline` for a fixed position in a sequence, and `entry` for the router or main agent. The `returns` column is `free_text` or `structured`, and `talks_to_user` is `yes` only if no other agent rewrites its words before the user sees them. Prompt size is logged in rough tokens, as characters divided by four.

A subagent already marked `tool_call` can still receive `as-tool`. In that case the verdict means that it stays, with a structured result.